Why might the first events of a turn be missing from a Claude Managed Agents stream? A likely cause is ordering: if the message was sent and the stream opened afterwards, anything that happened in between is not delivered, because a stream carries only what occurs once it is open. Reversing the two steps avoids the gap, and that ordering is called the stream-first pattern. In Python:

```python
with client.beta.sessions.events.stream(session_id=session.id) as stream:
    # the stream is live, so send now
    client.beta.sessions.events.send(
        session_id=session.id,
        events=[{"type": "user.message", "content": [{"type": "text", "text": "..."}]}],
    )
    for event in stream:
        print(event.type)
```